Credentials encrypted under an older key stay readable during a key rotation if the self-hosted Claude Managed Agents server is still given that older key. On the `postgres` store backend, the key used for encrypting goes in `store.credentials_encryption_key`, which must be set for this to work. Previous keys are supplied through the environment, since listing them in the YAML settings file stops the server from starting. They belong in `CMA_STORE__CREDENTIALS_ENCRYPTION_KEYS_RETIRING`, the variable for `store.credentials_encryption_keys_retiring`, which holds no keys by default.